A link between a thread and the project owner's own computer can keep an entire project in place. In claude.ai's new projects experience, the session of such a thread is among those that block deletion. The request then ends with nothing removed, unlike a partial delete in which some sessions are already gone. A Claude Enterprise organization sees this result as a 409 Conflict response from the Compliance API's Delete project endpoint.